Georgia, Colorado and Minnesota are marked as needing a browser in the state Medicaid policy checklist of the fraud-detection skill in Anthropic's anthropics/healthcare repository. Georgia's GAMMIS portal keeps about 70 Part II manuals behind a category select and per-row `__doPostBack` downloads, with no static URLs. Colorado's HCPF billing manuals are HTML pages (about 40 slugs) rather than PDFs, and the command-line tool curl gets 403 errors site-wide. Minnesota's MHCP Provider Manual is HTML-only, with about 55 sections and no PDFs, and a Radware bot manager blocks curl.